Priya is writing her first script to pull her design team's meeting notes out of their workspace, and she needs to know where to send requests and what to attach to them. The endpoint reference in the notion-api skill, part of the notion plugin in the anthropics/claude-tag-plugins repository, gives the answer. Every Notion API request goes to the base address `https://api.notion.com/v1/` and carries these headers:

```
Authorization: Bearer ${NOTION_API_KEY}
Notion-Version: 2025-09-03
Content-Type: application/json          # on any request with a body
```

The first two headers belong on all requests. `Content-Type: application/json` is added whenever the request has a body, such as one that creates a page. For anything beyond the skill's own summary, the reference names `https://developers.notion.com/reference` as Notion's official documentation.